An engineer at a sales training company must keep copies of recorded coaching calls, and he is deciding when his server should fetch them: the moment each one is ready, or later in groups.

The Recording & Transcription guide of the Zoom plugin for Claude offers both, because Zoom cloud recordings auto-delete after 30-120 days depending on account settings. Option 1 downloads immediately on a webhook, an HTTP notification from Zoom. When the event is `recording.completed`, the handler passes the payload to an archiving function:

```javascript
app.post('/webhook', async (req, res) => {
  if (req.body.event === 'recording.completed') {
    await archiveRecording(req.body.payload);
  }
});
```

Option 2 is a batch download through a scheduled job, which lists recent recordings and archives the ones not yet saved. The guide calls `archiveRecording` in both options without defining it.